**Q: Claude Tag assigned an action item from our call to the wrong person. I didn't set the thing up, so do I need to find whoever did, then fix the ticket and the notes page by hand?**

Neither is necessary. Anyone in the thread can correct Claude Tag, and it takes only a plain reply under the notes. For example, you could write that the action item belongs to a different teammate and name that person. Claude then updates both the ticket in the tracker and the published page so that they match.

The same approach works for a wrong date. Make these corrections before anyone starts on the ticket, after reading the action items against the transcript.